Specifications such as a 1M-token context window, 128K tokens of maximum output and a $5 / $25 price per million input and output tokens describe the capacity and cost of Claude Opus 4.8, but safety is covered elsewhere. A team that wants Anthropic's account of the model's safety evaluations, or of the decisions on its deployment, needs a different document. Both topics are written up in the Claude Opus 4.8 system card, found at https://www.anthropic.com/claude-opus-4-8-system-card.